The Zoom plugin's Video SDK Unity runbook, in Anthropic's knowledge-work-plugins repository, gives a four-step lifecycle order for a Zoom Video SDK app in Unity:

1. Initialize the SDK client/context and register event listeners.
2. Generate or fetch the session token from the backend.
3. Join the session and establish media streams.
4. Handle participant, media and control events while the session is active.

This sequence is the runbook's third check, "Confirm Lifecycle Order."